An application deployed across several platforms may need a model that accepts an advisory agentic-loop token allowance everywhere: both Microsoft Foundry hosting options (Anthropic and Azure), Claude Models on Google Cloud, Claude Platform on AWS and the Claude API. For task budgets, the beta Messages API feature that provides this allowance, six models appear in every platform's list. They are Claude Haiku 5.5, Claude Sonnet 5.5, Claude Sonnet 5.6, Claude Opus 4.8, Claude Opus 5 and Claude Opus 5.5.